**Choosing whether an agent may edit its memory**

Some saved files should be editable by the agent, such as a customer's preferences, while others are meant only for reading, such as brand guidance. Claude Managed Agents (public beta) settles this when a memory store is attached to a session. The `access` field of the store's entry in `resources` takes `"read_write"` for the first case and `"read_only"` for the second. In the Anthropic Python SDK, a session with a writable customer store looks like this:

```python
session = client.beta.sessions.create(
    agent={"type": "agent", "id": agent.id, "version": agent.version},
    environment_id=environment.id,
    resources=[
        {
            "type": "memory_store",
            "memory_store_id": store.id,
            "access": "read_write",
            "instructions": "This customer's personal preferences.",
        },
    ],
)
```